`claude_code.system_prompt` is an OpenTelemetry event from Claude Code that carries the complete system prompt, truncated at the content limit (60 KB by default). It arrives the first time a session sends each distinct system prompt, and again after compaction. Claude Code emits it only with `OTEL_LOG_USER_PROMPTS=1` under detailed beta tracing, which requires `ENABLE_BETA_TRACING_DETAILED=1` and `BETA_TRACING_ENDPOINT`. Interactive CLI sessions also need the organization to be allowlisted, while Agent SDK and non-interactive `-p` sessions don't. Detailed beta tracing has a high export volume and should be set only for debugging.